**`inference.provider` in self-hosted Claude Managed Agents**

The `inference.provider` value names the inference provider for a self-hosted Claude Managed Agents server, meaning the service that answers the server's model calls. It takes one of five values: `anthropic` (the Claude API), `bedrock`, `vertex`, `foundry`, or `gateway`. The last one refers to your own model gateway, and a gateway has a `format` setting as well. Self-hosted Claude Managed Agents is available by request, and your Anthropic account team handles that request.